**Auto mode's permission classifier after resuming a Claude Code session**

The permission classifier is the part of Claude Code's auto mode that reviews actions, and it has a prompt cache. Claude Code 2.1.281, released September 23, 2026, improved how the classifier behaved after a session was resumed in a new process. From that version it could reuse its earlier prompt cache instead of rewriting it. The improvement concerned that case specifically: auto mode, with a session picked up again in a new process.